Leila maintains the internal handbook that her architecture firm relies on. She would like Claude to look after it continuously, but her attempts so far have been scattered one-off requests, and she doesn't know where a proper handover begins.

Claude Tag lets Claude run an ongoing job, and handing one over takes four steps.

1. Give the work a channel. Leila creates or picks one where the work will live and where both she and Claude post.
2. Connect what Claude needs to read, such as a tracker, the channels where the work happens and the docs where decisions land. Asking `what can you access from here?` confirms it.
3. Tell Claude the goal, what it owns and which decisions to check with her.
4. Correct Claude as it goes, saying in the thread when it surfaces something useful or misses something, and saving the pattern.